**A plugin buried in a much bigger codebase**

Luis is a platform engineer whose company keeps nearly everything in one monorepo. His plugin lives there under `tools/my-first-plugin`, while the catalog his colleagues install from is a separate repository. He doesn't want to split the plugin out.

A `git-subdir` source fits. In a Claude Code plugin marketplace, each entry in `marketplace.json` has a `source` saying where to fetch the plugin, and `git-subdir` is for a plugin that is a subdirectory of some other repository:

```json
{
  "name": "my-first-plugin",
  "source": {
    "source": "git-subdir",
    "url": "your-org/monorepo",
    "path": "tools/my-first-plugin"
  }
}
```

The `url` field takes a git URL or an `owner/repo` GitHub shorthand, which is the form used above. Luis installs the plugin himself before sharing, because Claude Code first fetches remote sources at install and a wrong `path` shows up then.